**Limiting a federated role to specific Claude models on Bedrock**

*We use OIDC. I want engineers calling only the Claude models we've picked through `bedrock-mantle`. Where does each piece go?*

Create an IAM role scoped to those Claude models and split the work between its two policies. The trust policy says who may assume the role: it names your identity provider, which can be SAML, OIDC or AWS Identity Center. The permissions policy says what the role can do: grant `bedrock-mantle:CreateInference`, and only on the ARNs of the models you allow. Engineers then sign in through the provider, assume the role, and call Claude in Amazon Bedrock with temporary AWS STS credentials for sessions of up to 12 hours.